A controller has an address already tagged "Exchange" and "Custodian" in TRES Finance and wants to add "Vendor". He types only "Vendor" in the tag column of his spreadsheet.

Importing that file would leave the address with "Vendor" alone. The GraphQL mutation `setCustomAccountNameLabelTags(identifier: String!, tags: [String]!)` sets tags on an address and replaces the existing tags entirely rather than adding to them. The tres-import-contacts skill in the TRES Finance plugin for Claude Code does not merge tags automatically, so someone who only wants to add a tag must first merge it with the existing ones. Here the Contact Tag cell should read `Exchange, Custodian, Vendor`, producing:

```json
{
  "identifier": "<the address>",
  "tags": ["Exchange", "Custodian", "Vendor"]
}
```

The skill tells Claude to flag this overwrite to the user when updating existing contacts that already have tags.